**What to do when no Claude Science fix works**

Note what you asked and what Claude showed in response, because those are the two details to send when a problem in Claude Science (beta) outlasts the troubleshooting steps. If a figure still won't open after you try another network, for instance, keep your request and a description of what appeared. Then contact Claude support with both, starting from support.claude.com/en/articles/9015913.